When does a ticket router on the Claude API outgrow Claude Haiku 5.5? Three questions about the classification problem settle it. Does labeling a ticket correctly depend on deep knowledge of the subject? Is the set of intent categories, the labels to choose from, very large? Does reaching the right label involve complex reasoning? A yes to any of them can justify opting for the larger Sonnet model in place of `claude-haiku-5-5`, with cost, accuracy and response time weighed in the decision.